**Q: New to self-hosted Claude Managed Agents. What are my options for letting agents authenticate to outside systems?**

There are three mechanisms, each for a different need:

- **Agent identity** fits when an MCP server or gateway should give each agent its own access. Your server signs a short-lived token that names the agent.
- **A secret manager** determines where vault credentials live. The server keeps them in AWS Secrets Manager, Google Cloud Secret Manager, HashiCorp Vault, or Azure Key Vault.
- **Environment variable credentials** fit when an agent's commands call a service. The sandbox holds only a placeholder, and the egress gateway puts the real value into the agent's requests.

The first lets outside systems trust an agent, and the other two cover the credentials that your agents use.